**I remember reading that Scribd wanted to reuse what it learned from the Claude descriptions project for other things. Is that accurate?**

Yes. At the time of Anthropic's case study, Scribd, Inc. was developing a playbook out of its work on AI-generated metadata, the project in which Claude produces descriptive information, such as descriptions, for user-uploaded documents. The playbook was meant to be applicable to other types of metadata and to other content enhancements. It was described as in development rather than finished, while the company continued to refine and expand its use of AI-generated metadata.